A genealogy desktop program has a preferences dialog where hobbyists paste their own Claude API key. To hand the key over, the C# code currently writes it into an environment variable at runtime and then creates the client, which the developer finds roundabout.

`AnthropicClient` in the Anthropic C# SDK accepts options directly in an object initializer, so the detour can go:

```csharp
using Anthropic;

AnthropicClient client = new() { ApiKey = "my-anthropic-api-key" };
```

In the real program, the value from the preferences dialog takes the place of the literal string. `AuthToken` and `BaseUrl` are client properties as well.

Manual settings and environment variables are not an either-or choice, because the two approaches can be combined. The program can set `ApiKey` in code, for example, while `ANTHROPIC_BASE_URL` in the environment provides the base URL.